Quiet hours and breaks for Claude are set in Settings > Wellbeing. In the older Settings layout, the route is the monthly recap instead: click "Set quiet hours and breaks" below the daily activity chart. The recap also has a shortcut to quiet hours and break reminders, named "Decide when Claude is off," which appears on iOS and Android and in the older Settings layout on the web. The recap itself is available on Free, Pro, Max, and Ultra plans and shows only when memory is on.